**Our runbook says "have an admin make a compliance key in the Console." Half our staff only use claude.ai, so is that line even right?**

It is right for only one of two key types. The Claude Compliance API uses two, and the one you create depends on which Claude product your organization uses.

A **Compliance Access Key** is created in claude.ai by a primary owner or an organization owner. A **Console Admin API key** is created in the Claude Console by an organization admin.

Your runbook line describes the Console Admin API key. If the goal is a Compliance Access Key, both the place and the person change: it has to be a primary owner or organization owner working in claude.ai. Rewrite the step so it names the key type, the site and the role.